# Design Review Briefing: Zoom Event Streams

This briefing covers three questions to settle before building on Zoom WebSockets, which are persistent connections that deliver Zoom events to an app. The answers come from `setup-zoom-websockets`, a reference skill in the partner-built Zoom plugin for Claude, published in the anthropics/knowledge-work-plugins repository.

**1. Does the design need notifications or media?** The skill cautions that WebSockets and RTMS (Realtime Media Streams) are different things. WebSockets carry event notifications, meaning meeting events and user events, and they suit apps that react to what happens in Zoom. RTMS carries media streams of audio, video and transcripts, and it suits AI/ML work and live transcription. If the requirements mention real-time audio, video or transcript data, the skill directs the developer to the plugin's `rtms` skill instead.

**2. How many processes will connect?** Each subscription allows a single open WebSocket at any moment, a limit the skill marks as important. A new connection on the same subscription closes the existing one. A design in which two workers each open a socket on one subscription therefore leaves only the newer connection open.

**3. Is there a keep-alive?** The skill's Node.js pattern uses `setInterval` with a 30000-millisecond period, so a ping is sent every 30 seconds. A check on `readyState` skips the ping unless the socket, `ws`, is open:

```javascript
setInterval(() => {
  if (ws.readyState === WebSocket.OPEN) {
    ws.ping();
  }
}, 30000);
```